**Support reply: "`ant` picks up my profile and ignores my base URL"**

> I run the `ant` CLI against Claude Models on Google Cloud (Anthropic managed). It prints a note about which credential it chose, and `--base-url` seems to do nothing. Can I just hand it a token?

Your message raises three points, and a fourth setting is worth checking too.

The note appears whenever more than one credential is set, and it names the one that the CLI uses. An API key, an authentication token, or a configuration profile named by `--profile` or `ANTHROPIC_PROFILE` can be used in place of your Google Cloud settings. Make sure that none of them is set. A profile name that doesn't exist causes a different symptom: the CLI stops with an error.

You can't hand `ant` a token through a token provider or a Google credentials object. For this offering the CLI accepts neither, and it always obtains its access token from Application Default Credentials (ADC).

The `--base-url` behavior is expected. Requests for this offering go neither to that flag's value nor to `ANTHROPIC_BASE_URL`. The offering has its own base URL setting, `--google-cloud-base-url` or `ANTHROPIC_GOOGLE_CLOUD_BASE_URL`.

Finally, look for `ANTHROPIC_WORKSPACE_ID` or `--workspace-id`. With either one set, the CLI still adds an `anthropic-workspace-id` header, which requests to this offering must not carry. Name the workspace with `--google-cloud-workspace-id` or `ANTHROPIC_GOOGLE_CLOUD_WORKSPACE_ID`.

```bash
unset ANTHROPIC_API_KEY ANTHROPIC_AUTH_TOKEN ANTHROPIC_PROFILE
unset ANTHROPIC_WORKSPACE_ID
export ANTHROPIC_GOOGLE_CLOUD_PROJECT=my-project-id
export ANTHROPIC_GOOGLE_CLOUD_WORKSPACE_ID=my-workspace-id
```

Replace both placeholder values with your own IDs, and remove `--profile` and `--workspace-id` from the command line.